**The Informatica Plugin for Claude: An Overview**

Informatica is a plugin listed in the Claude marketplace. Its listing describes it as providing "governed catalog discovery for Informatica Intelligent Data Management Cloud," a platform abbreviated IDMC. The listing also attaches the label CDGC to that description.

Catalog discovery, in this plugin's sense, means searching an enterprise's data catalog to learn what assets exist and how they are governed. The search covers five kinds of entries across the enterprise catalog: tables, columns, files, glossary terms and policies.

Finding an asset is only part of the plugin's job. It also checks four governance properties: ownership, certification, sensitivity and applicable policy. From that catalog metadata it offers safe-usage guidance, and the listing places all of this before any data is queried. A person using the plugin can therefore learn who is responsible for a table and which rules cover it ahead of running a query against it.

Two prerequisites apply. An organization needs an Informatica IDMC tenant, and it needs the Informatica Catalog Discovery connector. The listing names both as requirements, so having only one of them does not meet the plugin's stated conditions.